An engineering manager at a logistics company is considering moving his team to a newer model. He wants to know whether better results would come with much heavier usage.

Anthropic tested this for Claude Opus 4.8. In her July 7, 2026 article on choosing a model and effort level in Claude Code, Lydia Hallie reported the finding following that model's launch. With each model on its default effort setting, Opus 4.8 produced better results than Claude Opus 4.7 on the same task for about the same number of tokens. Tokens are the pieces of text a model processes and generates, and effort is the setting that controls how much work Claude does on a request.

The comparison comes from Anthropic's own testing and covers default against default, which is the level Anthropic recommends for most tasks.